**Which label to show when an MCP object has no title**

A user interface that has to display a Model Context Protocol (MCP) object lacking a `title` follows a short rule in schema version 2026-07-28. In the general case, such as an `Implementation`, it should show `name`. A `Tool` without a `title` is treated differently, because one more field comes ahead of `name` whenever it exists. That field is the tool's `annotations.title`.